**A model for long agentic runs, on five platforms**

For research, knowledge work, and agentic coding that runs for a long time, Anthropic released a follow-up to Claude Fable 5 on September 1, 2026. It reached Claude in Microsoft Foundry, Claude Models on Google Cloud (Google managed), Claude Platform on AWS, Claude in Amazon Bedrock, and the Claude API. The predecessor's condition carried over: 30-day data retention is required, and zero data retention needs Anthropic's express authorization. The model is Claude Fable 5.1, ID `claude-fable-5-1`.